The cache diagnostics comparison on the Claude API examines request structure: it checks whether and where a request diverged from the previous one. It runs independently of whether the prompt cache actually hit. For that reason the `diagnostics` result on a response is meant to be read together with `usage.cache_read_input_tokens`, the usage count of input tokens read from the cache.